To let Claude answer questions about a report without chunking or searching it, a developer on the Claude API can extract every word of the file and send it along with the question. A prompt for a financial report opens with an instruction and wraps each input in its own tags:

```
Answer the user's question about the financial document.

<user_question>
{user_question}
</user_question>

<financial_document>
{financial_document}
</financial_document>
```

This include-everything method, known as prompt stuffing, is simpler than Retrieval Augmented Generation (RAG), though its larger prompts cost more and take longer to process.